`~/.claude/settings.json`, `.claude/settings.json`, and `.claude/settings.local.json` are three files where Claude Code hooks (handlers that run automatically at lifecycle events) can be defined, and the file determines the scope. A hook in `~/.claude/settings.json` applies to all your projects and stays local to your machine. One in `.claude/settings.json` applies to a single project and can be committed to the repo for sharing. One in `.claude/settings.local.json` also covers a single project but isn't shared, and the file is gitignored when Claude Code saves a setting to it.